A Go program that reports on an organization's activity can read seven kinds of analytics through the Anthropic Go SDK: summaries, users, chat projects, connectors, plugins, skills and artifacts. All seven are fetched the same way, by a GET request under `/v1/organizations/analytics/` that yields a `*pagination.PageCursor[...]` page together with an error. The methods are all named `List`, and they are grouped under `client.Organization.Analytics`. Chat projects sit deeper than the others, at `Apps.Chat.Projects`.

```go
// client is the SDK client, ctx is a context.Context
var query anthropic.OrganizationAnalyticsSkillListParams
page, err := client.Organization.Analytics.Skills.List(ctx, query)
```